**Decision guide: handling surprises during the Claude Code Migration Kit's survey build**

During Step 4 of Anthropic's Claude Code Migration Kit, fixers write patches for build errors and reviewers examine those patches. The prompt `prompts/05-survey-build.md` says what Claude should do in several situations.

*The same kind of error keeps appearing.* Claude does not patch each instance by hand. The prompt calls a recurring error pattern "a rulebook indictment, not N hand-fixes", which puts the fault in the rulebook that the port follows. Claude queues an amendment to the rulebook for the human and proposes regenerating the slice of code that the rule touched.

*A fixer has just written a file.* The fixer counts the port TODOs with a command instead of describing them:

```
grep -c 'TODO(port)' <file>
```

That number has to match the `todos=` value in the file's PORT STATUS trailer. Grep's output is the receipt, and the trailer is only the claim. The prompt gives the reason for the check: Run 3 shipped a trailer stating todos=1 when grep found 2.

*A fixer or reviewer is running on the session's default model.* The Model plan assigns fixers to the model filled in for `[fixer model]` and reviewers to the one filled in for `[reviewer model]`. Inheriting the session default instead is a deviation from that plan, and Claude has to log it.